Ask one question before loosening a Workload Identity Federation rule for an Idira Secure Workload Access (SWA) workload: does any part of its SPIFFE ID, the identity SWA assigns it, change? If nothing changes, write the ID out in full, because narrow rules limit which workloads can reach the Claude API. If part of it does change, a wildcard is justified. In both cases the setting is the rule's `subject_prefix`, and the wildcard character it takes is `*`.